**`raise ValueError` inside an MCP Python SDK tool**

`raise ValueError(...)` is how an example document tool, written for version 1 of the MCP Python SDK, handles invalid input. The check sits inside the function decorated with `@mcp.tool` and runs before anything is returned. Here `docs` is an in-memory dictionary of document IDs and contents, and `doc_id` is the tool's parameter:

```python
if doc_id not in docs:
    raise ValueError(f"Doc with id {doc_id} not found")

return docs[doc_id]
```

The error message includes the ID that was not found.